Declaring the beta Anthropic Terraform provider once in the root is not enough for a configuration made of several modules. Every module that uses the provider repeats the `required_providers` entry with `source = "anthropics/anthropic"`, while `version` stays in the root alone. A module that skips the entry produces a recognizable failure: `terraform init` stops after trying to fetch `hashicorp/anthropic`.